Tying rep activity to Salesforce outcomes in Common Room draws on several kinds of data, and each has its own tool. CRM records come from `commonroom_list_objects`, and rep actions come from `commonroom_query_analytics`. A contact's workflow history comes from `commonroom_list_action_logs`, but only where contact actions are enabled. Together with `commonroom_get_catalog`, these make up the four tools used by roi-attribution, a skill in the Common Room plugin for Claude.